**Q: My experience is that agent output gets harder to follow the longer a run goes. I figure Jane Street found the same with Claude Fable 5.1?**

Jane Street reported that problem with prior models but not with Claude Fable 5.1. Craig Falls, Head of Quantitative Research at the trading firm, said in Anthropic's case study: "While prior models became hard to follow the longer they worked, Fable 5.1 remains readable over long, multi-step tasks." His point concerns readability as a task runs longer. In the same statement, Falls said Claude Fable 5.1 solved more of Jane Street's coding problems than Fable 5 or Opus 5 in internal benchmarks.